An operations manager at a studio that publishes several phone apps has two jobs this afternoon. She needs company-wide numbers for a planning meeting, and she has to regroup people after a team reshuffle. Both jobs involve Runway, and she would like to ask an AI agent for help.

The Runway (runway.team) connector for Claude covers both. Its listed uses include asking agents for information about an org, its apps and its releases, and managing a team and organization in Runway. On the information side, it includes the tools `get_org`, `get_org_metrics` and `get_app`. On the group side, it includes `create_user_group` and `delete_group`.

Judging by the names, `get_org_metrics` fits her meeting preparation, while `create_user_group` and `delete_group` fit the reshuffle. The connector is added to Claude from its claude.com marketplace listing.